Selling factory-maintenance software means deploying wherever each customer hosts it: one plant on AWS, another on Google Cloud, a third with Microsoft. The vendor wants one runbook for declined requests and empty replies, and needs to know where Claude's advice applies.

Claude's troubleshooting guidance for refusals (declined requests) and fallback (retrying them on another model) lists seven platforms, each marked stable:

- Claude API
- Amazon Bedrock
- Amazon Bedrock (bedrock-runtime)
- Claude Platform on AWS
- Claude Models on Google Cloud (Anthropic managed)
- Claude Models on Google Cloud (Google managed)
- Microsoft Foundry

All three customers' clouds are represented. The runbook can open with the same check for each: see whether `stop_reason` is `refusal` before reading `content`.